**The nickname is on the list, but the server is still blocked**

Dana's web team always calls its server `staging`. She added that short name to the organization's list of permitted servers, yet Claude Desktop still shows "Your organization doesn't allow this SSH connection".

The list is `sshHostAllowlist`, which controls the hosts that Claude Desktop SSH remote sessions can reach. An entry that lists only an alias doesn't allow the host. The allowlist needs the `HostName` that the device's `~/.ssh/config` resolves the alias to. A developer's file might contain:

```text
Host staging
    HostName staging01.corp.example.com
```

Here `staging` is the alias, and Dana has to list `staging01.corp.example.com` in `sshHostAllowlist`. The file that matters is the `~/.ssh/config` on the device that runs Claude Desktop, so she checks the `HostName` value there.